The **Add it** button adds a locked-out admin's or owner's current address to the IP allowlist (beta); in Claude Enterprise this means an owner or primary owner. Turning the allowlist off is the alternative. Both fixes require **Save** plus a confirmation, and access can take up to 15 minutes to return. From a blocked address, the settings page opens, directly or through **Open IP allowlist**, only when the checkbox **Allow admins to access this settings page from any IP address** (Claude Console) or **Allow owners to access this settings page from any IP address** (claude.ai) is selected.